After moving her Enterprise organization to separate Claude Code rules per team, an Owner named Fatima notices that the design team is no longer blocked from `bypassPermissions` mode. She had put that restriction only in the company-wide JSON and assumed that the teams would inherit it.

Group configurations in Claude Code server-managed settings don't inherit anything. They merge neither with one another nor with the organization-wide configuration, so each must contain every setting that its group should have.

To restrict all members, Fatima adds the setting to every group configuration and to the catch-all, the **Everyone else** configuration for members who match no group configuration:

```json
{
  "permissions": {
    "disableBypassPermissionsMode": "disable"
  }
}
```

She edits them at **Organization settings > Claude Code > Managed settings** on claude.ai. Group configurations require an Enterprise plan and aren't available yet with HIPAA enabled.